`fetch_jwt_svid` below is a token provider for the Anthropic Python SDK: a function returning a SPIFFE JWT-SVID identity token as a string. It relies on `JwtSource` from `spiffe`, which connects to the SPIRE Agent socket at `SPIFFE_ENDPOINT_SOCKET`, and it passes the audience as a set of strings. The SDK invokes it before each token exchange, keeping the SVID presented for Claude API access unexpired.

```python
import os
import anthropic
from anthropic import WorkloadIdentityCredentials
from spiffe import JwtSource

AUDIENCE = "https://api.anthropic.com"
jwt_source = JwtSource()


def fetch_jwt_svid() -> str:
    return jwt_source.fetch_svid(audience={AUDIENCE}).token


client = anthropic.Anthropic(
    credentials=WorkloadIdentityCredentials(
        identity_token_provider=fetch_jwt_svid,
        federation_rule_id=os.environ["ANTHROPIC_FEDERATION_RULE_ID"],
        organization_id=os.environ["ANTHROPIC_ORGANIZATION_ID"],
        service_account_id=os.environ["ANTHROPIC_SERVICE_ACCOUNT_ID"],
        workspace_id=os.environ.get("ANTHROPIC_WORKSPACE_ID"),
    ),
)
```